**Show me what an Anthropic Java example looks like once it's rewritten as an ordinary class. Do any of the Claude calls change?**

None of them change. Anthropic writes its Java SDK examples as JDK 25 compact source files, which is where the bare `void main()` and `IO.println()` come from. The SDK doesn't require that style and supports Java 8 and later. For an earlier JDK, make two edits: move the body into `public static void main(String[] args)` inside a class, and replace `IO.println(...)` with `System.out.println(...)`.

```java
import com.anthropic.client.AnthropicClient;
import com.anthropic.client.okhttp.AnthropicOkHttpClient;
import com.anthropic.models.messages.Message;
import com.anthropic.models.messages.MessageCreateParams;
import com.anthropic.models.messages.Model;

public class AskClaude {
    public static void main(String[] args) {
        AnthropicClient client = AnthropicOkHttpClient.fromEnv();

        MessageCreateParams params = MessageCreateParams.builder()
            .maxTokens(1024L)
            .addUserMessage("Hello, Claude")
            .model(Model.CLAUDE_OPUS_5_6)
            .build();

        Message message = client.messages().create(params);

        message.content().forEach(contentBlock ->
            contentBlock.text().ifPresent(textBlock -> System.out.println(textBlock.text())));
    }
}
```

The client, request and response code is identical on every supported JDK.